**Pre-launch checklist for Claude prompt caching**

Run through these items before releasing a Messages API integration that sends `cache_control`. A *prefix* is the opening part of the prompt that gets cached, and a *breakpoint* is the block where it ends.

**Content**

- [ ] The cached material is stable and reusable, such as system instructions, background information, large contexts or frequent tool definitions.
- [ ] That material opens the prompt, the position where caching performs best.
- [ ] The prefix is long enough. Each model and platform has a minimum number of tokens for caching.

**Sameness across calls**

- [ ] All text and images, through the block marked with cache control, are 100 percent identical on each call. Anything less is a miss.
- [ ] Explicit `cache_control` markers, if used, stay in the same locations.
- [ ] Keys inside `tool_use` content blocks are emitted in a fixed order. Code in Swift or Go deserves a test, since these are among the languages that randomize key order during JSON conversion.

**Request settings**

- [ ] `tool_choice` does not vary between calls. Changing it invalidates the cache and forces a new entry.
- [ ] Image usage is consistent. Going from no images to some, or the reverse, anywhere in the prompt has the same invalidating effect.
- [ ] The thinking configuration and `output_config.effort` remain the same from call to call.

**Timing and monitoring**

- [ ] Repeat calls arrive within the cache lifetime, which defaults to 5 minutes.
- [ ] `cache_read_input_tokens` and `cache_creation_input_tokens` from `usage` are logged.
- [ ] Someone analyzes hit rates on a regular schedule and adjusts the caching strategy when needed.